In a planning meeting at a sports-statistics site, someone says, "We already fan out work across many agents in Claude Code, so our hosted match-recap agent is covered." The recap agent is built on Claude Managed Agents (beta), and it is not covered by that.

Two separate features share the name dynamic workflows. Claude Code's version works through Claude Code's own `Workflow` tool. The Managed Agents version is a setting on the agent being built, placed in its top-level `multiagent` field rather than in `tools`:

```python
multiagent={"type": "multiagent_20261001", "workflows": {"type": "enabled"}}
```

Passed to `client.beta.agents.create()` in the Python SDK, it lets the recap agent write a program that runs many agents in phases, which the server executes in the background. The team adds a `system` line about when to start a run and sets a session budget. On Amazon Bedrock this type is not accepted.